**Q: I believe every handoff from policy-starter to the other ai-governance-legal skills waits until the policy is adopted. True?**

Two of the three wait, but one comes earlier. The policy-starter skill in Anthropic's claude-for-legal repository pairs with `/ai-governance-legal:reg-gap-analysis` before adoption, to test the draft against a specific regulation or guidance. The other two handoffs apply once the policy is adopted. At that point `/ai-governance-legal:aia-generation` can be used to produce per-use-case training notes, and `/ai-governance-legal:vendor-ai-review` should be run against the vendors the policy references to check conformance. All three appear among the common next steps that follow a draft AI usage policy.